**Q: I'm building a lab tool, and I suspect my PI judges it like a discovery project, though we've never talked about it. That's just a difference in style that Anthropic's bio-research plugin wouldn't flag, right?**

It would flag it, and on two counts. The plugin's Optimization Function Selection skill names as a warning sign a researcher and a PI (principal investigator) who hold different evaluation frameworks without having discussed it. It separately warns against using basic science metrics for a tool, or tool metrics for basic science. In the skill, basic science is scored on how much was learned and how general the object of study is, while technology is scored on how widely used and how critical it is.